Signals and stops each have a gap that the other fills, which is why Claude API tasks are best limited with both. A signal (elapsed time, a last-call message or a task budget) is visible to the model but unenforced, so it doesn't hold when a call stalls. A stop (a task timeout, a call cap or `max_tokens`) is enforced but hidden, so when it acts alone the task ends with no answer.